**Why a token count fails on a request with server tools**

A developer comparing input size before and after enabling tool search on the Claude API will find that the usual counting route is closed: the token-counting endpoint does not accept server tools. The figure has to come from billing instead. Issue the request to the model with output limited to a single token, then take the billed input tokens it reports. The setting is `max_tokens: 1`. Keep in mind that this measurement spends real money, although very little, since the model is actually invoked.